The launch-your-agent skill, a Claude Code skill for building on Claude Managed Agents, was located in `.claude/skills/launch-your-agent/` according to the repo map of anthropics/launch-your-agent dated 2026-06-15. It consisted of a SKILL.md with 4 phases and a references/ folder holding interview, cma-api, examples-bank, overview-template with overview.css, and a build-sheet example. The same map listed `cma-primitives.md`, a full inventory of Claude Managed Agents primitives and limits taken from the live docs, with scheduled deployments included.